**Q: How does Claude know which tool call my output belongs to? I'm using Managed Agents from Python and there's an ID field I don't know how to fill.**

That field is `custom_tool_use_id`, and it takes the `id` of the `agent.custom_tool_use` event that announced the call. In Claude Managed Agents (beta, header `managed-agents-2026-04-01`), keep `event.id` when that event arrives on the session stream, run your tool, then send a `user.custom_tool_result` event:

```python
call_id = event.id  # from the agent.custom_tool_use event

client.beta.sessions.events.send(
    session_id,
    events=[
        {
            "type": "user.custom_tool_result",
            "custom_tool_use_id": call_id,
            "content": [{"type": "text", "text": "Deployed to staging."}],
            "is_error": False,
        },
    ],
)
```

Your output goes in `content` as a text block. Set `is_error` to `False` for a success and to `True` when the tool failed.